Marta administers the Claude Console for a game studio that uses zero data retention (ZDR) on the Claude API and has no special authorization from Anthropic to use Covered Models under ZDR. Last week she enabled 30-day retention for the narrative team's Workspace so that they could use Claude Fable 5.1, a Covered Model. Now the localization team reports that the same model fails for them, and they suspect her change didn't take.

Her change worked, but only where she made it. Data retention is configured at the Workspace level, so it must be turned on separately for each Workspace that will use Covered Models, which require 30-day retention. Marta needs to open the **Data retention** page (platform.claude.com/settings/privacy), pick the localization Workspace in the dropdown at the top, select "Standard data retention (30-day retention)", save, and accept the terms. Any further Workspace needs the same steps.